**Q: If two Claude Code mods both draw backdrops in the Desktop app, how does my hook avoid drawing for the other one?**

Check who owns the backdrop before you draw. A `ui.render` hook for `{ component: 'Backdrop' }` runs for every mod's backdrop, the drawing behind the conversation in the Desktop app's Code tab. Another mod can use the same scene name as yours, so test the plugin name and the scene together, and pass everything else to `next(e)`:

```javascript
on('ui.render', { component: 'Backdrop' }, async ($, e, next) => {
  if (e.props.plugin !== $.plugin.name || e.props.scene !== 'night-sky') return next(e)
  const { Box, Text } = $.ui.resolve(e)
  return Box({ backgroundColor: 'blue', children: [Text({ children: ['Night sky'] })] })
})
```

This code is the form for Claude Code v2.1.323 or later. Before that version, read `e.props.id` in place of `e.props.scene`.